**Q: I blanked my key with `ANTHROPIC_API_KEY=""` so `ant` would fall back to my login profile. That counts as having no key, right?**

It doesn't. Anthropic's `ant` CLI for the Claude API checks credential sources in order and takes the first match. An empty `ANTHROPIC_API_KEY` still wins its slot in that order, so `ant` authenticates with an empty key and never reaches the profile stored by `ant auth login`.

The variable must be unset, not emptied. For one command:

```sh
env -u ANTHROPIC_API_KEY -u ANTHROPIC_AUTH_TOKEN ant models list
```

This form drops `ANTHROPIC_AUTH_TOKEN` too, since it overrides profiles as well. `ant auth status` shows which credential source won, so run it the same way to check the result.